**Q: Reviewing a colleague's Python worker for Claude Managed Agents, and the same key shows up twice. Copy-paste slip?**

No, that is the expected shape for a self-hosted sandbox worker (beta). The environment key, read from `ANTHROPIC_ENVIRONMENT_KEY`, goes to the client as `auth_token` and to `EnvironmentWorker` as `environment_key`:

```python
environment_key = os.environ["ANTHROPIC_ENVIRONMENT_KEY"]
environment_id = os.environ["ANTHROPIC_ENVIRONMENT_ID"]
async with AsyncAnthropic(auth_token=environment_key) as client:
    await EnvironmentWorker(
        client,
        environment_id=environment_id,
        environment_key=environment_key,
        workdir="/workspace",
        tools=lambda env: [*beta_agent_toolset_20260401(env), get_order_status],
    ).run()
```

While reviewing, check the rest too. `environment_id` should come from `ANTHROPIC_ENVIRONMENT_ID`, `workdir` must point to a directory that already exists, `tools` supplies the built-in toolset plus the custom tool (`get_order_status` here), and awaiting `.run()` starts the worker.